Changed memory files may still need uploading, and a work item may still be in flight, at the moment you shut down a self-hosted Claude Managed Agents (beta) worker. To let a Python `EnvironmentWorker` deal with both before exit, avoid killing the process. Route the two signals to cancellation:

```python
task = asyncio.create_task(worker.run())
loop = asyncio.get_running_loop()
loop.add_signal_handler(signal.SIGINT, task.cancel)
loop.add_signal_handler(signal.SIGTERM, task.cancel)
with contextlib.suppress(asyncio.CancelledError):
    await task
```

The shutdown mechanism here is `task.cancel` on the task that wraps `worker.run()`.